**We don't have MDM. If I turn on "Block other accounts after a member signs in," is Claude Desktop fully locked to our organization?**

It's restricted but not locked. This Enterprise Admin Console switch keeps personal accounts and other organizations' accounts out of Claude Desktop with no device management needed. Once a user has used Claude Desktop signed in to your organization, the app blocks other accounts for that computer login starting at its next launch, and that holds on personal devices as well as company ones. However, whoever is at the device can remove the block, so the switch doesn't enforce sign-in. Real enforcement requires deploying `forceLoginOrgUUID`, the key that holds your organization's ID, through device management.